`as const` on an inline schema passed to `jsonSchemaOutputFormat()` lets TypeScript infer the type of `response.parsed_output` from that schema. This applies to structured outputs requests made with `client.messages.parse()` in Anthropic's TypeScript SDK. The inferred type includes `null`. An imported or generated schema gives `parsed_output` the type `unknown` instead.

```typescript
format: jsonSchemaOutputFormat({
  type: "object",
  properties: {
    name: { type: "string" },
    email: { type: "string" },
    plan_interest: { type: "string" },
    demo_requested: { type: "boolean" }
  },
  required: ["name", "email", "plan_interest", "demo_requested"],
  additionalProperties: false
} as const)
// parsed_output: { name: string; email: string; plan_interest: string; demo_requested: boolean } | null
```